A trivia-night app has an agent that fact-checks next week's questions online. The developer limited results to a few encyclopedias and assumes the answers therefore stay out of outgoing searches.

They do not. In Claude Managed Agents (beta), `allowed_domains` on `web_search` limits which sites results come from, not what the query contains, and the query still reaches the search provider. The permission policy is the control to use. Set `always_ask`, which holds each call for approval, on `web_search` if the agent handles data you would not want sent in a search query. Otherwise `always_allow` is the recommendation.

For `web_fetch`, set `auto` so the server evaluates each call, because a fetched URL can carry data to the site it points to. A Python entry in the agent toolset's `configs`:

```python
{"name": "web_search", "enabled": True,
 "permission_policy": {"type": "always_ask"}}
```